**Experienced with APIs, less so with agents. Which feature of self-hosted Claude Managed Agents lets an agent read and update records in systems we already run, some of them internal-only?**

Model Context Protocol (MCP) servers. An MCP server supplies an agent with tools for working in another system, an issue tracker for example. They suit two needs: reading or changing data in a service your team uses, and calling internal tools that can be reached only from your own network.

For the internal ones you can skip an MCP tunnel, because the self-hosted server makes its connections from within your network. Those connections are restricted to hosts on your allowlist, `mcp.allowed_hostnames`, which is empty until you fill it. Servers at private addresses need additional allowlist configuration.